**After the main goal stops moving**

A stalled primary metric does not have to end the tuning of a Claude-powered app against its eval. Other tracked numbers, either guardrail metrics or performance fields such as cost and latency, may still have room. The `/claude-api hillclimb` workflow offers to continue with whichever untried one has the greatest headroom, provided earlier gains are preserved. Because the user chose the original objective and might be satisfied already, their agreement comes before this change of target.